**`uv run main.py`**

`uv run main.py` starts the main application in the Claude Academy course "Claude with Amazon Bedrock" and is used to test the project's MCP client and MCP server together.

```bash
uv run main.py
```

A sample question is "What is the contents of the report.pdf document?" In the expected flow, Claude receives the available tools from the client and decides to use `read_doc_contents`. The client executes that tool on the MCP server, and Claude then receives the document contents and responds.